The existing support ticketing system figures among the prerequisites for routing tickets with Claude in two respects: the developer needs access to it and also familiarity with it. A further prerequisite concerns data. A sample set of historical support tickets is required, and its purpose is testing. Both should be in hand before building a workflow in which Claude classifies customer support tickets by criteria such as intent and urgency.